`low` and `medium` effort make Claude Opus 4.8 scope its work to what was asked, without going beyond the request. This follows from how the model treats the effort parameter, the control that tunes intelligence against token spend: it respects the chosen level strictly, most of all at the low end. The narrower scope is good for latency and cost. One caution applies at `low`, where moderately complex tasks carry some risk of under-thinking.